# Decision guide: choosing a review trigger by cost

Each repository enabled for Code Review for Claude Code has a review trigger, the setting that decides when a GitHub pull request gets reviewed. Code Review is available on Team and Enterprise plans, except for organizations with zero data retention enabled. Because billing is based on token usage, the trigger shapes the total. One review averages $15–25, and the figure scales with PR size, codebase complexity, and how many issues require verification.

| Trigger | When it runs | Effect on cost |
| --- | --- | --- |
| Once after PR creation | One time per PR | One review per PR |
| After every push | On each push | Cost multiplies by the number of pushes |
| Manual | When someone comments "@claude review" | No cost until that comment |

**Choose Once after PR creation** if one review for each pull request is enough.

**Choose After every push** if catching new issues as the PR evolves is worth the highest spend of the three options.

**Choose Manual** if people should pick which pull requests get reviewed, as in a high-traffic repository. The wording of the comment matters here. Commenting "@claude review" runs a single review, and later pushes start nothing. Pushes trigger reviews automatically only after someone comments "@claude review always" on that PR.

Whichever trigger you select, you can put a monthly ceiling on spending. Open Organization settings > Usage (https://claude.ai/admin-settings/usage) and configure the limit for the Claude Code Review service.